An engineer building a meeting-notes summarizer on Claude Models on Google Cloud (Anthropic managed) is writing an internal comparison of hosting options. He wants to know which special data handling arrangements exist there, and whether either comes automatically.

Two are offered on that platform. Zero data retention (ZDR) keeps customer prompts and responses from being stored at rest after the API response is returned, except where needed to comply with law or combat misuse. It is available on request, so his organization has to ask for it. HIPAA readiness, under which data can be retained with safeguards for protected health information, is also available, subject to the requirements set for Claude Models on Google Cloud (Anthropic managed).

His comparison should list the two separately, since they cover different feature sets. Both statements concern the Anthropic managed offering, where Anthropic is the data processor.